**Q: Our team already has a bundler we like, and I'd hate to add Vite just for this. Do MCP Apps only work with Vite and a single HTML file?**

No. Vite with the `vite-plugin-singlefile` plugin is a convenience that packs an MCP App's UI and its assets into one HTML file, and it is optional. You can use any bundler, or serve unbundled files, if you configure CSP (Content Security Policy).

That condition comes from how the UI is displayed. An MCP App's UI resource is rendered in a secure iframe with a deny-by-default CSP configuration, so CSS and JS assets either get bundled into the HTML or need CSP configured. Keeping your existing bundler is fine as long as you handle that configuration.